Coding, agent, and document workloads that formerly ran without thinking need about 16,000 more tokens of room on Claude Sonnet 5.6 at `low` effort. Classifiers need about 1,024 more, as do chat and support applications. The room is for thinking, which consumes output tokens and adds time. Moving to Claude Sonnet 5.6 is recommended for coding, agents, documents, and classifiers. Chat and support call for testing beforehand, since a reply can begin later. The Messages API parameter to increase by these amounts is `max_tokens`.